A prompt evaluation dataset, the set of inputs used to test a prompt for Claude, can be created in two ways. One is to assemble it manually, writing the entries yourself. The other is to generate it automatically by asking Claude to produce the test cases. The Claude Academy course "Claude with Google Cloud's Vertex AI" names both options and then demonstrates the automatic one, with a Python function that requests AWS-related tasks from Claude.